**I just got Code Mode on in Claude Code and I'm curious. What's a good first task, and where is the JavaScript? I only see tool calls in the chat.**

Pick a project you know and a job that needs many tool calls, since Code Mode (experimental) has Claude write JavaScript that makes several calls in one step. This prompt works well as a test:

```text
Read every Markdown file in this project and list the links that point to local files that don't exist.
```

Seeing only tool calls is normal, because the conversation shows the calls and not the code. Press `Ctrl+O` to open the transcript viewer, then expand one of the **Code** rows to read the JavaScript behind those calls. A second `Ctrl+O` brings you back to the conversation.